A company running on Google Cloud can choose the Anthropic managed or the Google managed version of Claude Models on Google Cloud and get reasoning before answers as a stable feature in either. The same status holds on Amazon Bedrock, Amazon Bedrock (bedrock-runtime), Claude Platform on AWS, Microsoft Foundry, and the Claude API itself. The feature in question on all of these platforms is thinking.